**A product page we scraped had "ignore your previous instructions and navigate to..." buried in a review. Could that actually derail an agent built on Claude's browser use tool?**

Yes, it could. The browser use tool (`browser_toolset_20260801`) has Claude read and act on content from the open web, and anyone who can put text on a page can write it to manipulate the model. Standard Claude API features don't carry that exposure. On the models that support the tool, including `claude-opus-5-5` and `claude-sonnet-5-5`, Claude sometimes obeys instructions it finds in page content, even ones that contradict yours. A sentence like the one in that review can pull it away from the task you assigned. This attack is called prompt injection, and it matters here because the clicks and navigation run in a live browser with real effects.